The Zoom Video SDK Flutter wrapper, as described on the SDK Architecture Pattern page of the video-sdk skill in the partner-built Zoom plugin, exposes helper-centric APIs and event constants. "Helper-centric" means that its functions are reached through domain helper objects, such as those for audio, video or chat. The page lives in Anthropic's knowledge-work-plugins GitHub repository, at `partner-built/zoom-plugin/skills/video-sdk/flutter/concepts/sdk-architecture-pattern.md`.